**My guess is that "fine-grained" means a spray of tiny, chopped-up tokens. Is that what Claude's tool input turns into?**

It tends to go the other way. When a tool in the Claude API has `eager_input_streaming: true`, the setting for fine-grained tool streaming, the fragments are typically longer than those of buffered streaming and split words less often. What changes most is timing: delivery begins as soon as Claude starts on a parameter, and each fragment is sent the moment it is written.

Strict tools don't always follow that pattern. Even with the field on, a strict tool's input may be delivered in bigger parts, or in a single piece when the call ends. Also remember that the fragments are unvalidated and may not add up to valid JSON.